`/agents` in Claude Code changed in two consecutive releases. Version 2.1.97 (April 8, 2026) placed a `● N running` indicator next to agent types that had live subagent instances. Version 2.1.98 (April 9, 2026) gave the command a tabbed layout: a Running tab showed live subagents, and the Library tab gained two actions, Run agent and View running instance.